The `claude-api` skill is an open-source Agent Skill from Anthropic. It supplies Claude with current reference material for building applications on Claude Platform: API reference, SDK documentation and best practices. Its scope is two Anthropic surfaces. One is the Messages API, and the other is Claude Managed Agents, which is in beta. With the skill loaded, Claude has detailed, up-to-date documentation for both while it helps a developer write code.